Swarm is an internal orchestration tool at the healthcare company League, built on Claude and used for larger builds and overnight autonomous coding sessions. A lead agent breaks the work down and spawns a team of agents, which execute it in parallel overnight. An engineer reviews the work the next morning. Anthropic's case study on League describes Swarm as built on Claude Code in one place and as built on the Claude Platform in another.